**Q: After upgrading the Anthropic Python SDK, my streaming loop received an event with a name I'd never handled. Is that a bug?**

Most likely it is intended behavior. In version 1.16.0 of the Anthropic Python SDK, released on 2026-10-20, the client began yielding server-sent events (the named events that make up a streamed response) whose event names it does not recognize. On 1.16.0 or later, such an event is passed along to the code iterating over the stream. Write your loop with a fallback branch, for example one that logs or skips an unfamiliar event, so that it doesn't assume every event has a name from a fixed list.